Not every plugin flagged as skipped in a marketplace validation needs repair. Sending the identical request later is the remedy when the code is `marketplace_sync_transient_fetch_budget_exhausted`, `marketplace_repo_access_denied`, `marketplace_host_unreachable`, `marketplace_host_timeout`, `marketplace_host_server_error` or `marketplace_host_rate_limited`. Other values usually signal a problem to fix, explained in `error`, and the set of codes may grow. These values appear as `error_code` within `plugin_errors` in the report from Validate Plugin Marketplace Archive, a Plugins API endpoint for Claude Enterprise organizations, excluding those with HIPAA readiness enabled.